`client.Organization.Analytics` is the part of the Anthropic Go SDK (anthropic-sdk-go) that holds organization analytics. It contains seven resources: `Summaries`, `Users`, `Apps.Chat.Projects`, `Connectors`, `Plugins`, `Skills` and `Artifacts`. Every one of them has a `List` method that takes a `context.Context` and its own query params type, sends a GET request to a path beginning with `/v1/organizations/analytics/`, and returns two values: a `*pagination.PageCursor[...]` page of results and an `error`.

```go
client.Organization.Analytics.Summaries.List(ctx, query)
client.Organization.Analytics.Users.List(ctx, query)
client.Organization.Analytics.Apps.Chat.Projects.List(ctx, query)
client.Organization.Analytics.Connectors.List(ctx, query)
client.Organization.Analytics.Plugins.List(ctx, query)
client.Organization.Analytics.Skills.List(ctx, query)
client.Organization.Analytics.Artifacts.List(ctx, query)
```

The type of `query` differs from method to method.